**Q: The embedded Zoom meeting looks broken on my page, and I suspect my stylesheet's `* { margin: 0; }` reset. Could that be the cause?**

Yes, it could. The `build-zoom-meeting-sdk-app` skill in the Zoom plugin for Claude (anthropics/knowledge-work-plugins) warns, in its notes on the Zoom Meeting SDK for web, that a global `* { margin: 0; }` breaks Zoom's UI. Its advice is to avoid global resets and to scope your styles to your app's own container. The skill contrasts the two approaches like this, with `.your-app` standing for that container:

```css
/* BAD */
* { margin: 0; padding: 0; }

/* GOOD */
.your-app, .your-app * { box-sizing: border-box; }
```